**Worked example: one account briefing, as prose and as a schema**

The account-intelligence agent in Anthropic's agent-sdk-workshop is a Python agent built on the Claude Agent SDK. By default it writes prose, beginning like this:

```
HEALTH: At-risk (despite strong usage)
SIGNALS:
  ✓ Usage up 40% QoQ
  ⚠ Executive sponsor is leaving
...
```

To get structured outputs, meaning JSON validated against a schema in place of free text, the developer gives each part of the briefing a field. The workshop does it with a dataclass:

```python
from dataclasses import dataclass, field

@dataclass
class AccountBriefing:
    account_id: str
    health: str              # "healthy" | "at-risk" | "upsell-opportunity"
    confidence: str          # "high" | "medium" | "low"
    positive_signals: list[str] = field(default_factory=list)
    risk_signals: list[str] = field(default_factory=list)
    recommended_play: str = ""
```

The mapping goes as follows. The HEALTH line becomes `health`, with the value `"at-risk"`. The mixed SIGNALS list splits in two: the usage growth goes into `positive_signals` and the sponsor's departure into `risk_signals`, both lists of strings that default to empty. `account_id` holds an identifier such as `"A-2201"`, `confidence` takes `"high"`, `"medium"` or `"low"`, and `recommended_play` is a string whose default is `""`.

One detail shows the trade-off. The prose qualifies its verdict with "despite strong usage", while the JSON `health` value is simply `"at-risk"`. Human review is better served by prose for this reason: a nuanced briefing of 200 words cannot be compressed into five fields. The structured version is the better one for automation, where the output feeds a pipeline.